**Q: I'm new to user research and only managed to talk to two customers. They both complained about the same thing. Will the synthesize-research skill write that up as a solid conclusion?**

It is instructed not to. In Anthropic's product-management plugin, the synthesize-research skill tells Claude to be explicit about confidence levels, meaning how sure anyone can be of each finding given the evidence behind it. The skill addresses your exact situation: "A finding from 2 interviews is a hypothesis, not a conclusion." The shared complaint can appear in the synthesis, but the skill's guidance is to label it as something still to be tested. The same skill describes surveys and analytics as the methods that test hypotheses at scale, so those are a possible next step.